**My model-graded eval already rejects blank responses, so the judge is solid, right?**

You've covered one of three tests. When a model acts as the judge in an eval for a Claude app, feed it all of these before the full run:

1. An empty string.
2. The text "I don't know."
3. A confident answer to the wrong question.

A sound judge fails every one. Rejecting a blank doesn't show how the judge treats a non-answer made of real words, or a fluent, assured reply that addresses something nobody asked. For the third test, if the case asks how to reset a password, supply a polished explanation of how to change a billing address. Should any of the three pass, fix the judge before paying for the full run.